**SDK helpers for structured outputs**

The helpers that ship in the Claude SDKs for structured outputs transform JSON schemas, and Java, PHP, and Ruby each have helper options. Structured outputs, a stable feature of the Claude API, make Claude's response follow the JSON schema included in a request. One concrete schema transformation appears in the Rust SDK: passing a schema through `anthropic::json_schema::transform()` before sending it moves constraints that the API does not support into field descriptions.